Sun-hee, a site reliability engineer, is chasing an unrelated bug in Claude Code's debug log when she spots a line containing `the API refused this tool's input schema`. Her session seems healthy, and Claude has even called the MCP tool in question.

The line names a tool whose input schema the Claude API rejected in a request. Claude Code recovers by removing some or all of that schema and resending the request, so Claude can still call the tool. Because of the removal, Claude's calls might not match the original schema.

Older versions behaved differently. Before Claude Code v2.1.300, every turn that included the refused schema failed with a 400 error naming the tool by its position. Sun-hee forwards the log line to the server's maintainer, since the lasting fix is correcting the schema on the server.